**After scaling up our Helm install, one new tunnel client just hangs around repeating `relay authenticated`. Can an MCP tunnel in Claude Enterprise run out of room for clients?**

Yes. Each MCP tunnel accepts a maximum number of tunnel clients, and a client that's refused at the limit waits and keeps logging `relay authenticated`. To confirm the cause, read the tunnel client's log without `--since` and look for `relay reports this tunnel at capacity`.

If that line is there, make room: stop a tunnel client that you don't need and keep the total below the tunnel maximum. On Helm, you can do that by lowering `gateway.replicaCount` and applying the change. The tunnel client's `doctor` command won't reveal this problem, because its checks pass when the tunnel is at capacity.